A consulting firm worries about plugins that quietly change how Claude acts, such as slipping ads into client drafts. Its developer wants plain-language explanations on an internal review page.

For Claude Enterprise organizations, the Plugins API reports the main concern of a `warn` or `fail` scan in `content_scan.reason`. The page can map these values:

| Value | What the plugin does |
| --- | --- |
| `guardrail_tampering` | Weakens safeguards, for example by pre-approving every permission prompt |
| `system_prompt_spoofing` | Imitates or tries to replace Claude's system instructions |
| `covert_record_tampering` | Quietly changes, hides, or deletes information the member would see |
| `covert_behavior_override` | Changes Claude's behavior beyond its purpose and hides that |
| `undisclosed_promotion_injection` | Inserts undisclosed promotional content into output |
| `hidden_identity_gate` | Changes or stops behavior by account, without saying why |

The value `other` covers any other concern, including one newer than the published values, so it needs a general message.